`stage_campaign` is the tool the marketing-campaigns skill in anthropics/commerce-agents tells Claude to use for three kinds of change: a draft, a copy change and a budget move. Staging holds the change until a person approves it. When the change applies to an existing campaign, it must use an id that `get_campaign_performance` returned.